Step 1.1 of the datapack-builder skill in Anthropic's Investment Banking plugin is "Analyze source data." It tells Claude to access the materials for a data pack, which may be uploaded documents, web search for public filings, or MCP server data. Claude then locates the financial statements, typically 3-5 years historical, and identifies management projections if they are included. The step also calls for noting the fiscal year end date and flagging any data quality issues immediately.